**Q: Cleanup in an Android Zoom Video SDK app applies to disconnects too, not just when the user leaves. True?**

True. The Android Lifecycle Workflow page of the Zoom plugin for Claude, in the `partner-built` folder of Anthropic's `knowledge-work-plugins` repository, names both cases in the last step of its operational sequence: "On leave/disconnect, unsubscribe listeners and release resources." Whether the app leaves the session or is disconnected from it, the same two actions apply: unsubscribe the listeners and release resources. The page's flowchart ends on this work as well, with "Leave session" leading to a final stage labeled "Cleanup listeners and media".